A contractor building a desktop kiosk for a hotel lobby has written code that signs in to a video meeting service, and the reply handler she registered never runs. Her program compiles and the call goes out, yet nothing comes back.

The Windows message loop troubleshooting guide addresses this. It belongs to the Meeting SDK skill of the partner-built Zoom plugin in Anthropic's knowledge-work-plugins repository. According to the guide, the Zoom Windows SDK dispatches its callbacks through the Windows message pump, the loop in which an application takes messages off its queue and dispatches them. When an application processes no Windows messages, the callbacks are queued but never delivered.

Her fix is to drain the queue whenever she waits:

```cpp
MSG msg;
while (PeekMessage(&msg, NULL, 0, 0, PM_REMOVE)) {
    TranslateMessage(&msg);
    DispatchMessage(&msg);
}
```